**Checking whether a Claude Code session is a background job**

Telling a background session from an ordinary one became possible from inside the session with Claude Code v2.1.221. Three values were introduced: `interactive` for any session that isn't in the background, `background job · attached` for a background session with a terminal connected, and `background job · unattended` for one without. Background sessions are the ones listed in agent view, a research-preview feature. The value appears in the `Session kind` row of the `/status` command, a row that earlier releases lacked.